# Catching bad `wag` values in Python before the API call

Workload authorization grants (WAG, beta, available by request) let an agent in Claude Managed Agents call an MCP server under its own identity. The setup lives in a vault credential whose `auth` object has `type` set to `wag`. Because its fields have strict formats, a provisioning script can screen them locally first:

```python
from urllib.parse import urlparse

def check_wag_auth(auth):
    problems = []
    url = auth["mcp_server_url"]
    parts = urlparse(url)
    host = parts.hostname or ""
    if len(url) > 2047:
        problems.append("URL longer than 2,047 characters")
    if parts.scheme != "https":
        problems.append("URL must be https")
    if parts.port is not None:
        problems.append("explicit port: only the default port is allowed")
    if parts.username or parts.password:
        problems.append("username or password in URL")
    if not host.isascii() or host.endswith("."):
        problems.append("hostname must be ASCII with no trailing dot")
    scope = auth.get("scope")
    if scope and (len(scope) > 512 or len(scope.split()) > 16):
        problems.append("scope over 512 characters or 16 values")
    tenant = auth.get("aud_tenant")
    if tenant and (len(tenant) > 256
                   or not all("!" <= c <= "~" for c in tenant)):
        problems.append("aud_tenant: max 256 printable ASCII, no spaces")
    return problems
```

The function encodes the three maximums: 2,047 characters for `mcp_server_url`, 512 characters and 16 space-separated values for `scope`, and 256 characters for `aud_tenant`, your account identifier on the authorization server.

Three rules remain for a person to verify. The hostname has to be public, the URL can't point to an MCP tunnel, and `scope` accepts OAuth scope values except those that Anthropic reserves.

An empty `problems` list says only that the values are well formed. Even a successful create call proves little, since creating the credential never contacts the MCP server. To test it, start a session with the vault, send a message that needs one of the server's tools, confirm the tool call if approval is required, and look in the session's events for `agent.mcp_tool_result` carrying the tool's output.